One Claude feature on Amazon Bedrock can be described as neither available nor unavailable for Claude Mythos 5.2 and Claude Fable 5.2, because it has not been verified in either direction. A developer should not tell a colleague that it works with these models on Bedrock, and should not say that it is ruled out. The accurate word is "unconfirmed", and the feature in question is token counting.